**How does a morning digest widget get its content, and does it eat into my usage?**

*I'd love a widget on my iPad that has a summary waiting for me at breakfast, but I'm wondering what runs it and whether it's free.*

For content such as a morning digest, Claude sets up a scheduled task, and the widget gets its content from that task. It isn't free of usage: each run of the task counts toward your plan's usage limits. Once you're past those limits, runs use your usage credits if you have them turned on.

This applies to the custom Home Screen widgets that Claude for iOS builds in a chat, which are in beta on the Pro, Max, and Ultra plans.